**Questions and answers: Haiku 5.5, Sonnet 5.5 or Opus 5.5 for a low-latency agent**

These answers describe one eval on the Claude API, reported in the Claude Cookbook's latency optimization guide (November 2, 2026). Its quality bar was 95% of tasks correct. Each model setting ran with four loop variants: prefetch (saving the agent's first lookup) and bigger pages (an option on its lookup tools), each on or off. p50 is the median and p90 the 90th percentile. Latency results may differ between runs.

**Was the smallest model the quickest to finish?**
No. Haiku 5.5 at medium and high effort took the longest, at 7.0–9.7s p50 and 22.8–33.1s p90, compared with 3.5–5.4s p50 for Sonnet 5.5. Its advantage was price, roughly $0.002–$0.003 per task.

**Why are there no results for Haiku 5.5 at low effort?**
It was excluded from the final test. A score of 90.4% on the baseline loop left it too far under 95% for prefetch or bigger pages to make up the difference.

**Which model finished tasks fastest?**
Opus 5.5 with fast mode, which speeds up output, ran at 2.3–3.7s p50 and 5.1–7.1s p90. All twelve of its settings passed (96.9–100.0%), and high effort with no loop changes was the sole 100.0%. It was the most expensive, at about $0.056–$0.080 per task.

**How much did effort matter for Sonnet 5.5?**
Low effort failed in every loop variant (93.8–94.9%) and high effort passed in every one (97.5–98.1%). Medium effort passed only with prefetch by itself (97.1%) or bigger pages by itself (95.9%).

**What is the budget option for a chat agent?**
Sonnet 5.5 at medium effort with prefetch was suggested. It cost $0.0162 per task versus $0.0557 for the Opus 5.5 fast mode pick, about a third, while p50 rose from 2.3s to 3.9s, about 1.6 seconds.